**Q: Anthropic's data-visualization skill bans dual-axis charts just like 3D charts, doesn't it?**

**A:** Only 3D charts get an outright ban. The skill, part of the Data Analyst plugin in anthropics/knowledge-work-plugins, puts its rule on 3D this way: "Never. They distort perception and add no information."

Dual-axis charts are treated more leniently, with the instruction to use them cautiously. The skill's concern is that they can mislead by implying correlation. It attaches one requirement when such a chart is used, which is to label both axes clearly.